**How to Create and Check a Project with the Agent SDK Dev Plugin**

The Agent SDK Dev plugin, available on the Claude plugin marketplace, helps with starting a Claude Agent SDK application and with checking it afterward. The steps below assume that the plugin is installed.

**Step 1: Run the creation command.**

```
/new-sdk-app
```

This command starts a new Agent SDK project interactively.

**Step 2: Answer the prompts.** There are four things to supply: the language (TypeScript or Python), the project name, the agent type and the starting point.

**Step 3: Let the command set up the project.** While guiding you through setup, `/new-sdk-app` configures the environment files and installs the latest SDK version automatically. It also writes working examples that are tailored to your use case.

**Step 4: Develop the application.** Verification comes after this stage.

**Step 5: Ask Claude for a verification.** Once development is done, make this request:

```
Verify my Agent SDK application
```

The request runs comprehensive checks on the application and produces a detailed report with recommendations.

**Step 6: Read the result.** The plugin's verification agents, which carry out the checks, assign one of three overall statuses: PASS, PASS WITH WARNINGS or FAIL. Alongside the status they list specific recommendations, and these reference the official SDK documentation.